**Reference: The Eight Tools of the MeetGeek MCP Server**

MeetGeek's entry in the Claude marketplace is an MCP server for MeetGeek API integration. Its stated purpose is to provide tools for managing meetings, transcripts, highlights and insights. Eight tools are named in the listing, with this spelling and capitalization:

```
meetings
meetingDetails
transcript
highlights
summary
insights
teamMeetings
uploadRecording
```

Separately, the listing names the core MeetGeek features that the server exposes: meeting management, detailed metadata, full transcripts, summaries, highlights, insights, team-level views and recording uploads. These are given as examples of core features. Judged by name alone, the tools and the features line up as follows.

| Tool | Feature its name suggests |
|---|---|
| `meetings` | Meeting management |
| `meetingDetails` | Detailed metadata |
| `transcript` | Full transcripts |
| `highlights` | Highlights |
| `summary` | Summaries |
| `insights` | Insights |
| `teamMeetings` | Team-level views |
| `uploadRecording` | Recording uploads |

Three of the names join two words with a capital letter in the middle: `meetingDetails`, `teamMeetings` and `uploadRecording`. The other five are single lowercase words, of which `transcript` and `summary` are singular, and `meetings`, `highlights` and `insights` are plural.

The listing also gives a reason for exposing these features through a server. It says that doing so allows teams to automate post-meeting workflows and to extend MeetGeek's value beyond its native interface, meaning MeetGeek's own application.